Mateo, a solo engineer starting a property-management company, dislikes tools that click buttons behind a curtain. If an agent is going to be part of his business, he wants to see the calls that create it. The launch-your-agent skill in Anthropic's anthropics/launch-your-agent repository was designed for someone like him. Its stated audience is a technical founder who is self-directed and working inside Claude Code, and its design decision is to "Show the machinery (curl/`ant`), don't hide it." When Mateo types `/launch-your-agent` and builds on Claude Managed Agents, the curl and `ant` commands are meant to be in view. The repository's README describes the skill as educational and notes that, because it explains each step, it is more token-intensive than a purpose-built agent would be.